A recruiting platform is clearing out old screening agents and expects everything built on them to be retired in the same moment. After the cleanup, some jobs show as retired at once, some later, and a few never do.

In Claude Managed Agents (beta), the `deployment.archived` webhook fires when a deployment is archived directly or because its agent was archived. Deleting the agent leads to different results:

- A scheduled deployment is archived at its next scheduled run.
- A deployment without a schedule is not archived automatically.

These rules explain the three groups: archived agents, deleted agents with scheduled deployments, and deleted agents with unscheduled ones. The cleanup script should not wait for an immediate `deployment.archived` after deleting an agent, and it needs to archive unscheduled deployments directly.